Halfway through a Vercel deployment, a site reliability engineer is asked for an identifier beginning with `env_`. He ran the setup step earlier and did not write anything down.

Nothing is lost. In the webhook-demo of the `anthropics/claude-quickstarts` repository, `ant apply .` records the IDs of the resources it creates in a lockfile, `claude-lock.json`. From the `managed-agents/self-hosted-sandboxes/webhook-demo/` directory, he reads the ID of the self-hosted environment, the work queue his provider drains, with `jq`:

```sh
jq -r '.resources["./environments/webhook-demo.yaml"].id' claude-lock.json
```

The output is the `env_...` ID a provider needs. For the next step he turns to the README of the provider he is deploying, here `vercel/`. Each provider's README tells you where that ID goes and how to start a test session.